**Our admin page loads a memory, a person edits it for ten minutes, then saves. How do I avoid clobbering changes made in between?**

Attach a `precondition` to the save. In Claude Managed Agents, UpdateMemory can be made conditional on the content hash of the memory, which is a text document in a memory store:

```http
POST /v1/memory_stores/{memory_store_id}/memories/{memory_id}
anthropic-beta: agent-memory-2026-07-22

{
  "content": "<edited text>",
  "precondition": {"type": "content_sha256", "content_sha256": "<hash of the text you loaded>"}
}
```

If the hash doesn't match, the update is rejected with `409` `memory_precondition_failed_error`, and your page can reload the memory before trying again. The `precondition` is optional. Update is the only operation in this beta API that accepts it, so leave it off create and every other memory call.